**Out of known causes for a failed attach on Claude Platform on AWS**

An administrator has gone through the key policy, the key's state and location, and their own permissions, yet the customer-managed encryption key (CMEK) won't attach on Claude Platform on AWS. What helps next is learning which principal made the refused call and, if the call was cryptographic, its encryption context. Both details are in CloudTrail in the key's account, in the denied `kms:` event. Once the underlying problem is fixed, clicking **Save** again retries the attach.